**I'm defining a type for Amazon Bedrock's Managed Agents session list. What fields does each item have?**

Every item in the `data` array of the beta List Sessions response (`GET /anthropic/v1/sessions`) has these fields:

- `type`, always `"session"`
- `id`, which starts with `sesn_` and is at most 64 characters long
- `agent`
- `archived_at`
- `created_at`
- `created_by_me`
- `resource_arn`
- `resources`
- `status`
- `title`, a human-readable title that stays null until set
- `updated_at`
- `usage`

Besides `title`, the fields `archived_at`, `resource_arn` and `usage` can be null, so mark them as nullable. The timestamps `archived_at`, `created_at` and `updated_at` are date-time strings.